**Worked example: part 4471-B at two revisions**

The `supplier-quote-request` skill in the Claude for Manufacturing plugin illustrates its revision-mismatch stop with part 4471-B. A file might be called `4471-B-RevC-final-v2.pdf`, but the skill tells Claude not to trust that name. A filename records what somebody typed, while the title block on the drawing states what the drawing is, so the revision is read from the title block.

In the example, the records conflict, and the skill's sample report opens this way:

> "Stopping before assembling the package. The document library holds 4471-B at Rev C, dated 2026-06-11. The NetSuite item master records Rev B, and the open demand on PO-8841 was placed against Rev B. Those cannot both be current."

The report offers two possible explanations: the item master was not updated when C released, or C was released and never flowed to purchasing. It picks neither. The skill's rule is to name both revisions, both sources and both dates and to leave the conflict unresolved, since a controlled-document question belongs to an owner other than the skill. The sample closes by asking document control to confirm which revision the sourcing action is against before anything goes to a supplier.

Sending both Rev B and Rev C and letting the supplier sort it out looks helpful, but the skill forbids it. The resulting bids cannot be compared, and the supplier learns that the plant's configuration control is unreliable at the moment it is setting prices.

Guessing is also costly. According to the skill, a wrong revision causes no visible trouble for months while the supplier quotes, wins, tools up and ships parts that are right against its print and wrong against the buyer's. The discovery comes at first article with luck, and otherwise at the customer.